**Q: My webhook subscription call to an MCP server came back with `CallbackEndpointError`. How can I tell whether my endpoint was down or just answered wrong?**

Read `data.reason` on the error. In the MCP Events extension (SEP-3415, created 2026-10-05, status Final), a server can confirm that your callback URL wants deliveries by POSTing a `verification` envelope containing a `challenge` nonce, which your endpoint echoes in a `2xx` body:

```json
{"challenge":"<nonce>"}
```

If the server reached your endpoint but did not get the nonce back, the error has `data.reason: "challenge_failed"`. If it could not reach the endpoint at all, you get the same `CallbackEndpointError` with the connection-failure category that applies: `connection_refused`, `timeout` or `tls_error`. So `challenge_failed` points to your handler's response, and the other three point to connectivity or TLS.